Helen designs the database tables that store her employer's Claude activity records. She wants a column showing whether the person who approved a desktop extension also accepted a legal notice at that moment, and she had planned to ask administrators to fill it in by hand.

The Compliance API supplies this. In the feed at `GET /v1/compliance/activities`, the `desktop_extension_allowlisted` activity, written when an extension joins an organization's allowlist, has an optional `attestations` array. It lists the legal attestations given with the change and is empty when the request carried none.

Every entry has two strings. `type` names the attestation, for example "safe_for_phi", which means acceptance of the HIPAA notice shown for the change. `content_hash` is a client-reported digest of the accepted legal text. Helen's loader should handle both an empty array and a missing field.